`output_config.task_budget.remaining` is incompatible with on-demand compaction, the Claude API beta `compact-2026-09-04` that summarizes earlier messages into a `compaction` block. Including it on the compaction request returns a 400. The same 400 comes back on any request that carries the `compaction` block, so the field has to stay out of every later turn that includes the summary.